A developer at a furniture retailer is connecting an internal tool to Zoom Contact Center and has to list the permissions her app will request. She would like a pattern she can learn, since the list of endpoints is long.

The partner-built Zoom plugin in Anthropic's knowledge-work-plugins GitHub repository (`partner-built/zoom-plugin`) includes `skills/oauth/references/granular-scopes.md`, which pairs each Zoom API endpoint with its granular OAuth scope, the permission string the endpoint requires. Across the Contact Center groups Agent Statuses, Asset Library, Call Control, Campaigns, Dispositions, Engagements and Flows, every scope follows one shape:

```
contact_center:<action>:<resource>:admin
```

The action is `read`, `write`, `update` or `delete`. Getting a flow, for instance, needs `contact_center:read:flow:admin`. The pattern tells her what a scope looks like, but she still checks the table for each endpoint, because the action does not always match the endpoint's verb.